A quality manager notices the same kind of slip recurring at several trial sites, and the statistician asks her whether the affected participants stay in the analysis.

Anthropic's clinical-trial-protocol skill, in the anthropics/healthcare repository, addresses both concerns in its guidance on protocol deviations, which are departures from the protocol or good clinical practice. It describes four management activities. Root cause analysis investigates why a deviation happened. Corrective action prevents it from recurring. Preventive action identifies and addresses potential deviations before they occur. Trend monitoring tracks deviation rates to identify systemic issues, which is what a repeated slip across sites may be.

For the statistician, the skill says that major deviations may exclude a participant from the per-protocol (PP) population used in analysis. The word is "may," so exclusion is possible but not automatic.